Personal Finance linked accounts (Claude beta, Pro, Max and Ultra plans, US only) can't be used in a chat that already ran code, made files, or started from an artifact. When Claude isn't using your accounts in a chat, update the app on iOS or Android, ask Claude to use your linked accounts, and check that Plaid, the connector to your banks, is on. Starting a new chat outside a project is another option. If the app still fails, open claude.ai in a browser with the same account and begin a new chat there.